**No secret in my constructor, yet verification works**

*I inherited a Python service that wakes a self-hosted Claude Managed Agents worker. The client gets only `auth_token`, and nothing hands a signing key to the verification call. How can it be checking anything?*

The key arrives through the environment. The client reads `ANTHROPIC_WEBHOOK_SIGNING_KEY` and uses it for `client.beta.webhooks.unwrap()`, so the call itself takes just the body and the headers:

```python
environment_key = os.environ["ANTHROPIC_ENVIRONMENT_KEY"]
client = anthropic.AsyncAnthropic(auth_token=environment_key)

event = client.beta.webhooks.unwrap(raw.decode(), headers=headers)
```

Two separate values are involved. The `auth_token` is the environment key, generated in the Console on the environment's page. The signing key serves webhook verification, so make sure `ANTHROPIC_WEBHOOK_SIGNING_KEY` is set wherever the service runs.